An administrator at a manufacturing firm connected the company's GitHub Enterprise server so that engineers could use Claude Code cloud sessions. The check in admin settings passed, yet sessions couldn't reach the repositories. Her habit became starting a throwaway session after each configuration change to see whether it really worked.

The Test connection check for GitHub Enterprise in admin settings now does more of that work. Claude Code 2.1.314, released October 30, 2026, improved it to also connect the way cloud sessions do, as a second test. It warns when that second test fails.

After changing anything about the GitHub Enterprise setup, she runs Test connection and looks for the warning. A warning tells her that connecting the way cloud sessions do failed, even if the first test passed, so she can investigate before engineers run into it.